Whether an oversized `max_tokens` value fails a request depends on the model. Claude Opus 5.6 asks only that the input fit in the context window, so it accepts a request even when input and `max_tokens` together exceed the window. Claude Opus 4.1 adds the two and returns a 400 error if the total is too large. That Claude Opus 4.1 error occurs when the request lacks the beta header `model-context-window-exceeded-2025-08-26`.